**Way to tell where a skill came from inside a mod hook?**

In a Claude Code mod, handle `skill.prompt`, the event for a skill's text, and read two fields on the event object `e`: `e.pluginName` and `e.path`. Together they tell you which plugin or file the skill came from. Both fields require Claude Code v2.1.299 or later, so update before relying on them. This hook writes them to the transcript and passes the event on unchanged:

```javascript
on('skill.prompt', async ($, e, next) => {
  $.ui.log('Skill from plugin ' + e.pluginName + ', file ' + e.path)
  return next(e)
})
```

Knowing the origin lets your hook change the text of one plugin's skills and leave the others as they are.